An operations lead at an insurance broker oversees a document-processing service that is exposed as a Model Context Protocol (MCP) server. Handling a claim takes four tools in sequence and a long reference table. Copies of the procedure have drifted apart across teams, and loading all of it into every conversation feels wasteful.

This is the kind of job the MCP Skills extension (`io.modelcontextprotocol/skills`) suits. A skill is a directory with a `SKILL.md` instruction file and optional supporting files, and skills are useful for reusable workflows that combine several tools or need supporting references, such as document processing or code review.

Serving the claims procedure as a skill from that same server keeps the instructions with the service they describe. Clients discover the workflow from its metadata and load the instructions and the reference table only when needed. SDK and host support is still being implemented.